**Two EKS clusters have two different issuers**

Pods in a staging cluster and pods in a production cluster carry different `iss` claims, since every EKS cluster has a unique OIDC issuer. For Claude API Workload Identity Federation on the projected-token path, the URL to register as federation issuer is therefore the cluster's own, such as `https://oidc.eks.us-west-2.amazonaws.com/id/6FA42E7BFDE8549CB...`. The AWS CLI looks it up by cluster name:

```bash
aws eks describe-cluster --name <cluster-name> --query "cluster.identity.oidc.issuer" --output text
```